At a video game studio, some Claude settings in Slack are changed by a deploy script and others by producers working in claude.ai. A tools developer building a change-history dashboard has started writing two collectors: one that wraps the script, and one that asks producers to log their edits in a spreadsheet.

A single Activity Feed query replaces both. A change to Claude Tag records the same Activity Feed events whether it is made with the Claude Tag API (beta, Claude Enterprise organizations only) or in claude.ai. The dashboard can therefore query the feed once and parse one set of events for the script's changes and the producers' changes alike, provided the Compliance API is on for the organization, since recording depends on it.

A few changes are exceptions to the matching behavior. Replacing a secret is one of them, so the developer handles that case separately.